A code review session in the Claude Managed Agents beta might need a label, a repository, credentials, a spending cap and an opening message. Those map to `title`, `resources`, `vault_ids`, `budget` and `initial_events`, the last taking a value like `[{"type": "user.message", "content": [{"type": "text", "text": "Review the auth module."}]}]`. `metadata` and `async_tools` (`{"type": "enabled"}`) are also available. All seven sit beside the required `agent` and `environment_id` in the CreateSession body.